Interest and penalty on a late estimated tax payment start running from that payment's own due date rather than from the following quarter's date. That timing is the reason given for an instruction about overdue quarters: Claude should tell the business owner plainly that a quarterly payment was missed, and should not quietly spread it across the quarters still to come. The instruction and its rationale come from the tax-season-organizer skill in Anthropic's small-business plugin, published in the anthropics/knowledge-work-plugins repository on GitHub.